**Q: For renewal on a Claude Enterprise MCP tunnel with two installs, I assumed I'd drop a new `tls.crt` on one of them and keep the old key. Correct?**

Neither part is right. Renewing your own server certificate means issuing a new `tls.crt` and a new `tls.key` from your certificate authority (CA), both meeting the server certificate requirements. Check the new certificate, and once it passes, write both files to each install.

Verification is per install as well. Read the `mcp-proxy` log on each one and look for `TLS certificate reloaded`, which appears within 2 minutes of writing the files. The exception is a Helm install whose pods are in `Init`: delete those pods so that they restart, and skip the log check.